**The confirmation for adding a group mapping**

The confirmation that the Claude for Government Admin Console shows when an admin adds a group mapping was changed in release 2026.11.04.1. It began warning that members already on an Anthropic-managed seat tier who are not in a mapped group may be moved to a different seat tier when a group is first mapped to it. It also began giving the group's size as "this group has N members".